Tomás inherited a plugin with a short Markdown file that reviews code, and he is unsure which settings at the top of it he must keep. The file is a legacy plugin command. The create-cowork-plugin skill in Anthropic's knowledge-work-plugins repository places such files at `commands/command-name.md`, written as Markdown with optional YAML frontmatter. None of the four frontmatter fields is required.

`description` is a brief text shown in `/help`, under 60 characters. `allowed-tools` is a string or array naming the tools the command can use. `model` overrides the model with `sonnet`, `opus` or `haiku`. `argument-hint` documents the expected arguments for autocomplete. The skill's example sets three of them:

```markdown
---
description: Review code for security issues
allowed-tools: Read, Grep, Bash(git:*)
argument-hint: [file-path]
---
```

For new plugins, the skill prefers `skills/*/SKILL.md` over commands.